**Q: After I install the srt sandbox on Windows, how much of my user folder can sandboxed commands see?**

Installing the Windows (alpha) sandbox of Anthropic Sandbox Runtime (srt) makes two things in your profile readable. One is the set of directories where per-user tools install themselves, such as `AppData\Local\Programs`, `AppData\Roaming\npm`, `go` and `.nuget`. The other is the configuration files that package managers read. Tools installed under the profile therefore run, and npm, pip, NuGet, Maven, Gradle and git find your configuration, including the sign-in for a private package feed.

Everything else stays unreadable: documents, desktop, downloads, your projects, and other applications' data under `AppData`. A defined list of credential stores is denied outright.